Getting JSON logs at debug level from the Zoom RTMS SDK is a matter of environment settings. The quickstart in the partner-built Zoom plugin (anthropics/knowledge-work-plugins) offers json and progressive as output formats, chosen with `ZM_RTMS_LOG_FORMAT`. Verbosity can be trace, debug, info, warn or error, chosen with `ZM_RTMS_LOG_LEVEL`. A third variable, which the quickstart shows with the value `true`, is `ZM_RTMS_LOG_ENABLED`.

```bash
ZM_RTMS_LOG_ENABLED=true
ZM_RTMS_LOG_LEVEL=debug
ZM_RTMS_LOG_FORMAT=json
```